To put two lines of text one under the other in a Word file generated with the `docx` JavaScript library, create two paragraphs, each wrapping a single run of text:

```javascript
new Paragraph({ children: [new TextRun("Line 1")] }), new Paragraph({ children: [new TextRun("Line 2")] })
```

Packing both lines into one run, as in `new TextRun("Line 1\nLine 2")`, is marked as wrong. The instruction never to use `\n` for line breaks is flagged as important in docx-js.md, the tutorial in the Resume Generator demo's docx skill in Anthropic's claude-agent-sdk-demos repository.